Usage credit purchases on Claude Pro, Max, and Ultra plans, which pay for use beyond plan limits, are non-refundable, including when the subscriber cancels the subscription or deletes the account. Credits already used are never refunded. Exceptions apply where local law requires them or in cases of fraud. Separately, certain account changes, such as upgrading to Team in place, lead to a refund of credits bought directly from Anthropic.